# Design note: which headers the MCP Inspector sends during OAuth

**The problem.** Some deployments route by header. One hostname may serve several tenants, with `X-Environment: staging` selecting among them. If that header reached the MCP endpoint but was missing from the OAuth endpoints beside it, the two would be routed inconsistently.

**The rule.** The MCP Inspector copies a server's custom `headers` onto OAuth requests addressed to that server's own origin. The requests covered are protected-resource discovery, authorization-server discovery, client registration, the code exchange, refresh and revocation.

**The boundary.** No other origin ever receives these headers. An authorization server hosted elsewhere was named by the server being tested, not chosen by the person running the Inspector, and custom headers frequently contain credentials.

**Limits on copying.** Even within the same origin, two restrictions apply. Any header that the OAuth request already sets keeps its value. `Authorization`, `Cookie`, and the framing and content-negotiation headers are left out of the copy entirely.

**Proofs the Inspector generates itself.** DPoP (RFC 9449, sender-constrained tokens, covered for MCP by an experimental extension) is off unless enabled for a server. Once it is on, the Inspector holds one ES256 key for that server and signs a proof for each token request. What follows depends on the authorization server. A response with `token_type: DPoP` leads the Inspector to present the token under the `DPoP` scheme, signing a fresh proof for every call to the MCP server and answering a `use_dpop_nonce` challenge one time. An authorization server that ignores the proof and hands back Bearer tokens is unaffected.